**Annotated listing: memory tool plus tool result clearing in Python**

One call to the Claude API is enough to turn on both the memory tool and tool result clearing:

```python
client = anthropic.Anthropic()

response = client.beta.messages.create(
    model="claude-opus-5-6",
    max_tokens=4096,
    messages=[{"role": "user", "content": "Hello"}],
    tools=[{"type": "memory_20250818", "name": "memory"}],
    betas=["context-management-2025-06-27"],
    context_management={"edits": [{"type": "clear_tool_uses_20250919"}]},
)
```

**`client.beta.messages.create` and `betas`.** Context editing is in beta, so the call goes through the beta namespace and names `context-management-2025-06-27`.

**`tools`.** The entry with type `memory_20250818` and name `memory` gives Claude memory files. Their purpose here is to hold details from tool results that will be cleared, so Claude can retrieve them later in a workflow too long for the context window. While editing many files, for instance, Claude can maintain a summary of the changes already made.

**`context_management`.** The `clear_tool_uses_20250919` edit removes old tool results on the server. With no further options it activates at the default trigger of 100,000 input tokens and keeps the 3 most recent tool uses.

**`model`.** This line decides how many reminders Claude gets. The memory tool instructs Claude to save progress as it works. With the two features combined, the API also warns Claude to save important information when the context approaches the clearing threshold, except on Claude Opus 5.6 and Claude Sonnet 5.6, where no such warning is sent. The listing uses `claude-opus-5-6`, so it calls for a test of whether Claude saves what it needs before clearing begins.

The tool, the beta and the edit belong in the same request.